**When attached files can't be read by Claude Science code**

In a HIPAA organization, files don't move freely between a Claude Science chat and members' machines. Attaching a file to the chat doesn't make it readable to code in the virtual machine on the member's computer. In the other direction, Claude is unable to bring files into the chat from that computer or from an SSH machine. Data without protected health information (PHI), which has to stay out of Claude Science, reaches the virtual machine through the message box: select **+**, then **Add folder**.